# Code review: a cited help answer with the Anthropic Python SDK

The change under review calls the Claude API with citations, the feature that returns quoted passages supporting Claude's claims. It answers loyalty program questions from a plain text string, `article`.

```python
document = {
    "type": "document",
    "source": {
        "type": "text",
        "media_type": "text/plain",
        "data": "WARNING: This article may be out of date. " + article,
    },
    "title": "Loyalty Program Details",
    "citations": {"enabled": True},
}
response = client.messages.create(
    model="claude-sonnet-5-5",
    max_tokens=2048,
    messages=[{"role": "user", "content": [document, {"type": "text", "text": QUESTION}]}],
)
print(response.content[0].text)
```

**Comment 1: move the warning.** Text in `data` is split into sentences that can be cited, so the warning becomes quotable as part of the article. Notes about a document belong in `context`, a top-level string on the block that Claude can use but cannot cite:

```python
document = {
    "type": "document",
    "source": {"type": "text", "media_type": "text/plain", "data": article},
    "title": "Loyalty Program Details",
    "context": "WARNING: This article may be out of date.",
    "citations": {"enabled": True},
}
```

**Comment 2: the request is fine.** A single user message carrying the document block followed by the question text block, with `max_tokens=2048` and `claude-sonnet-5-5`, matches the Claude Cookbook citations notebook.

**Comment 3: read every block.** With citations on, `content` arrives as several `text` blocks. The first may be just an introduction, so printing index 0 can drop the actual answer. Blocks making claims from the document have a `citations` array; introductions, separators like "\n\n" and uncited remarks do not. Check before iterating:

```python
for content in response.content:
    print(content.text, end="")
    if hasattr(content, "citations") and content.citations:
        for citation in content.citations:
            print(f' ["{citation.cited_text}"]', end="")
```